**List Telemetry Destinations on Google Cloud (Anthropic managed)**

List Telemetry Destinations on Google Cloud (Anthropic managed) goes through `claude.googleapis.com`. The URL names the project, the `global` location and `claudeOrganization/invoke`, followed by the endpoint path `/v1/organizations/telemetry_destinations`. Authentication is a bearer token printed by `gcloud auth application-default print-access-token`, and `ANTHROPIC_GOOGLE_CLOUD_PROJECT` supplies the project.

```bash
curl https://claude.googleapis.com/v1/projects/$ANTHROPIC_GOOGLE_CLOUD_PROJECT/locations/global/claudeOrganization/invoke/v1/organizations/telemetry_destinations \
    -H 'anthropic-version: 2026-10-21' \
    -H "Authorization: Bearer $(gcloud auth application-default print-access-token)"
```